**Q: I assume break-trace writes up a multi-paragraph memo explaining each break?**

It doesn't. The break-trace skill, in the GL Reconciler plugin of Anthropic's anthropics/financial-services repository, has Claude state the root cause of a reconciliation break (a mismatch between the general ledger, or GL, and the subledger) as a single sentence in this form:

"⟨side⟩ ⟨did what⟩ because ⟨reason⟩"

The sentence names the side involved, says what it did, and gives the reason. One of the skill's own examples reads: "Subledger used WM/R 4pm rate; GL used Bloomberg close — FX break of 12 bps on the base amount." That one sentence goes into the `root_cause` field of the JSON object the skill returns for each traced break.